The `sources` block of the `anthropic_beta_claude_tag_slack_workspace` data source, part of the Anthropic Terraform provider, is read-only and accompanies the `settings` block. It has one member for each setting: `enabled`, `environment_id`, `guest_policy`, `instructions`, `model` and `reply_mode`. Each member names the settings level, such as a Slack workspace or a Slack channel, that the matching value in `settings` comes from.

```text
sources.enabled
sources.environment_id
sources.guest_policy
sources.instructions
sources.model
sources.reply_mode
```